**Q: I manage a portfolio and sit on a few deals. If my firm followed Anthropic's guide "The AI investment firm", what would I hand off and what would I keep?**

Your role falls under portfolio management and deals, which the guide treats as one front-office seat. Anthropic has Claude take on three pieces of its work: the morning brief, what-ifs and diligence checks. Your team would keep judgment, its market view and the choice of which deals to do. The split appears in the chapter "The new operating model", where Anthropic says that Claude can now take on routine work while people focus on decision-making.